**Q: Why does Artemis Security's CEO care more about how the company operates than about racing to build AI products?**

Shachar Hirshberg, co-founder and CEO of Artemis Security, gave his reasoning in "The Claude Code guide for startups," dated August 20, 2026: "Everyone's racing to build AI products. Far fewer are rebuilding how their company actually runs. The second one is the bigger unlock." He said Artemis Security runs as an AI-native company, "not a company that happens to use AI." By his account, working this way raises the company's velocity and allows it to help customers stop attacks at machine speed. His remarks appear under the guide's second principle, "Automate the tedium."